After styling edits are made in a Vaadin application, theme usage can be checked automatically. This behavior is claimed in the Claude marketplace listing of the Vaadin plugin, a tool for building Vaadin applications. As the listing describes it, the check follows styling edits specifically, and it concerns theme usage in the project being worked on.